The head of a research desk has connected her firm's market data feeds to Claude and wants to know where the numbers in a peer valuation sheet will come from when several options exist.

The comps-analysis skill in Anthropic's anthropics/financial-services repository, which builds comparable company analyses, sets a fixed order. Claude is told to check first for MCP data connectors. If the S&P Kensho MCP, FactSet MCP or Daloopa MCP is available, Claude should use them exclusively for financial and trading information and should not use web search. Only when those MCPs are unavailable does the skill direct Claude to Bloomberg Terminal, SEC EDGAR filings or other institutional sources. The reason the skill gives for putting the MCPs first is that they provide verified, institutional-grade data with proper citations.